If a person asks for their personal data to be deleted while a litigation hold covers that data, the request and the hold conflict, and a lawyer is the one who decides the outcome. A hold on the individual's data is one of the listed reasons to escalate a data subject request. That allocation of the decision is set by the dsar-response skill in the privacy-legal plugin of Anthropic's claude-for-legal repository.